A teaching assistant is preparing a workshop in which thirty students will convert a recorded talk to text and then get discussion questions from it. He wants everyone's environment set up the same way before any code runs.

The workshop is built on the Claude Cookbook's Deepgram notebook, published April 10, 2024, which transcribes audio with Deepgram's speech-to-text service and sends the transcript to Claude. Its first cell installs every Python dependency:

```python
%pip install requests ffmpeg-python
%pip install deepgram-sdk --upgrade
%pip install requests
%pip install anthropic
```

The `requests` package downloads the audio file, `deepgram-sdk` supplies the Deepgram client, and `anthropic` supplies the client for the Claude API. The Deepgram line carries the `--upgrade` flag. Students run the cell by clicking the play button on its left, or by clicking the cell and pressing Shift+Enter (Shift+Return on a Mac).